**Q: Our desk is used to a simple buy/hold/sell scale. I assume the rating box in the initiating-coverage skill's report uses just those three?**

It uses five. In Task 5 (Report Assembly) of the initiating-coverage skill, part of the equity-research plugin in Anthropic's anthropics/financial-services repository, the rating box on page 1 shows one of BUY, OUTPERFORM, HOLD, UNDERPERFORM or SELL.

Alongside the rating, the box carries five market figures: the current price, the target price, the 52-week range, the market cap and the enterprise value. The rating box is one of the required elements of the page 1 Investment Summary.